A connector that finishes loading on request 2 can alter both the system prompt and the tool definitions of a Claude API conversation, as can resume logic that re-derives them after a restart. No message has been edited, yet earlier `thinking` blocks fail the preserved-thinking prefix check. Sending the saved prompt and tool text again, whether after a restart or a model switch, is the repair. When `prefix_diff.py` lists a system difference and a tools difference together with no message differences, the pattern is `system_and_tools_changed`, kind `multiple`.